"The code execution cannot proceed because sdk.dll was not found." is the message shown when the DLLs of the Zoom Video SDK for Windows are not in the output directory. The Zoom plugin's Build Errors Guide offers two fixes. One is a Post-Build Event that copies the SDK binaries:

```cmd
xcopy /Y /D "$(SolutionDir)SDK\bin\*.*" "$(OutDir)"
```

The other is to copy all DLLs from `SDK\bin\` to the output directory manually.